The Workspace data retention setting in the Claude Console, offered to Claude API organizations with zero data retention, covers API requests and responses from the Workspace. Features that need to store data in order to work are outside its scope. Examples include the Batch API, the Files API, and Claude Managed Agents sessions.